A backend engineer has been handed a C++ project that joins Zoom video sessions on Linux. Every file calls a different getter, and she cannot tell where any object comes from.

The video-sdk skill in the Zoom plugin for Claude, found in the partner-built folder of Anthropic's knowledge-work-plugins repository, offers a way in. It describes the Zoom Video SDK for Linux as following a hierarchical singleton pattern and says that understanding this hierarchy is the key to navigating the entire SDK. One SDK object sits at the top, and everything else is reached by walking down from it:

```cpp
IZoomVideoSDK* video_sdk_obj = CreateZoomVideoSDKObj();
IZoomVideoSDKSession* session = video_sdk_obj->getSessionInfo();
IZoomVideoSDKUser* myself = session->getMyself();
```

With that picture, she can trace each call in her project back through its parent object to the single `IZoomVideoSDK` at the root.